**Q: I'm brand new to this. How does the AI Governance Legal plugin find out how my team handles AI governance, and where does it write that down?**

That is the job of the `cold-start-interview` skill. It runs an interview that learns your AI governance practice, and it writes the result to this file:

```
~/.claude/plugins/config/claude-for-legal/ai-governance-legal/CLAUDE.md
```

The skill builds the file from materials that include your AI policy and a reference impact assessment, so those are worth having ready. The output is a `CLAUDE.md` file in the `ai-governance-legal` folder, which sits under `claude-for-legal` in the Claude plugins config directory.